A hobbyist cataloguing his sailing club's rulebook has two Python lists: pieces of text and the numeric representations generated from them. He needs somewhere searchable to keep them, with each pair kept together.

A vector store does this job. It is step 3 of the retrieval-augmented generation (RAG) implementation in the Claude Academy course "Building with the Claude API", where the text pieces are called chunks and the numbers are called embeddings:

```python
store = VectorIndex()

for embedding, chunk in zip(embeddings, chunks):
    store.add_vector(embedding, {"content": chunk})
```

`VectorIndex()` creates the store used in the course, and `zip` pairs each embedding with its chunk. `add_vector` receives the embedding plus a dictionary holding the original text under `"content"`. Storing both matters because a later search must return the actual text, not just numerical values.